Two work items in the charter of the Model Context Protocol (MCP) Governance Working Group address conduct and newcomers. "Code of Conduct reporting and handling path formalised" carries a target date of 2027-03-31. "Onboarding & mentorship culture doc" carries a target date of 2027-04-30. Each has the status Planning, and the champion for each is listed as TBD, meaning that the charter names nobody to drive them yet.